Advisor tool executors running Claude Fable 5.2 or Claude Mythos 5.2 had a short list of allowed advisors as of November 9, 2026. The advisor model had to be one of these:

```
claude-fable-5-2
claude-mythos-5-2
```

Any other advisor produced a 400 error. The rule was one of the changes from Claude Fable 5.1 that could break existing code, and Claude Mythos 5.2 was open only to organizations verified through Anthropic's verification programs.